**Q: How is the comps table supposed to be laid out in Anthropic's initiating-coverage report template?**

It has to come in two parts. The template belongs to the initiating-coverage skill, which is part of the equity-research vertical plugin in Anthropic's anthropics/financial-services GitHub repository, and it structures an equity research initiation report. Its trading comparables figure, titled "Comparable Companies Analysis", carries a format rule marked critical: "Comp table must have two-part structure with statistical summary."

Part 1, "Individual Company Data", has one row for each peer company and one for the company being covered. Part 2, "Statistical Summary", summarizes the same columns of figures in statistical rows. A table that lists the companies and omits the summary does not meet the template's requirement.